Better coding, stronger reasoning, improved agentic skills and more capable practical knowledge work, all at an unchanged price: that is how Anthropic's changelog characterizes the model that follows Claude Opus 4.7. The model in question is Claude Opus 4.8, identified as `claude-opus-4-8`. The comparison is Anthropic's own claim, and its baseline is Opus 4.7, both for the four areas of improvement and for the cost.